**`--algorithm ecdsap384` in MCP Registry DNS login**

The `--algorithm ecdsap384` flag goes on `mcp-publisher login dns` when the local key in `key.pem` is ECDSA P-384. The Ed25519 form of the command carries no `--algorithm` flag. For P-384, the private key is read with `openssl ec` and `grep -A4`, then passed via `--private-key`. Run it after the TXT record on the domain's apex has propagated; the official MCP Registry it logs in to is in preview.

```bash
MY_DOMAIN="example.com"

PRIVATE_KEY="$(openssl ec -in key.pem -noout -text | grep -A4 "priv:" | tail -n +2 | tr -d ' :\n')"
mcp-publisher login dns --algorithm ecdsap384 --domain "${MY_DOMAIN}" --private-key "${PRIVATE_KEY}"
```